**I've always assumed you should remove thinking blocks before handing a conversation to a different Claude model. Still right?**

Under preserved thinking on the Claude API, don't do that. Filtering `thinking` blocks on a mid-conversation switch is an edit made by your harness, and it can trigger `predecessor_missing`, the break reported when a thinking block is missing from the middle of the replayed chain. The stripping is also unnecessary. As of 2026-09-03, a block that the current model cannot read is dropped by the API's model check, not rejected, so the switch itself does not fail the request. Remove any filter on `type == "thinking"` from the code path that changes models, and replay the blocks as you received them.